Oleg, a solo game developer, has avoided starting a new conversation in Claude Code for days. He fears Claude would forget how to build the project and which folders are off limits, so he keeps piling unrelated tasks onto one long thread.

The `/clear` command is meant for his situation: it starts fresh but keeps project memory. That memory lives in `CLAUDE.md`, a plain markdown file that Claude reads automatically at the start of every session in that directory. Because `CLAUDE.md` carries the durable context forward, the chat history does not need to. Oleg makes sure his build commands and hard constraints are written in `CLAUDE.md`, checks what memory Claude is using with `/memory`, and then runs `/clear` each time he moves to a different task, which spares him the noise that long sessions accumulate.